A career changer is considering a job running rental properties. She pictures walkthroughs and inspections, and she asks a friend how much of the day actually goes to answering people.

One estimate comes from Teddy Ho, Principal Product Manager at AppFolio, a company that makes software for the real estate industry. According to Ho, as cited in Anthropic's case study of AppFolio, property managers spend up to half their workday on communications with residents, owners, and vendors. The figure is an upper bound, "up to half," and it is Ho's claim.

The case study explains why the load is heavy. Daily messages range from urgent maintenance requests to sensitive policy discussions, and a single interaction might require checking lease terms, verifying maintenance history, and coordinating with multiple vendors. AppFolio uses Claude in Amazon Bedrock for AI-assisted responses to such communication.